**Matching a disabled key to a config file**

Ingrid manages several staging servers, each with a Claude API key in its configuration. She has just switched one key off by its ID, but two keys share similar names, and she wants to see which server's configuration holds the affected key.

The Claude API's beta Disable API Key endpoint (`POST /v1/organizations/api_keys/{api_key_id}/disable`) returns a `BetaAPIKey` object that includes `partial_key_hint`, a partially redacted hint for the API key:

```json
"partial_key_hint": "sk-ant-api03-R2D...igAA"
```

In this example the hint shows some leading and trailing characters with the middle left out. Ingrid compares those visible characters with the keys in her configuration files to spot the right server. The field's type is string or `null`, so she cannot count on a hint in every response; when it is `null`, she still has the key's `id` and `name`.